Claude Opus 5.5 and Claude Fable 5.2 have the same Messages API and tool use patterns. Each always uses adaptive thinking, in which the model determines when and how much to think, and each returns a 400 error for forced tool choice. Those parts of a request carry over when the model ID changes, shown here in Python:

```python
model = "claude-opus-5-5"  # Before
model = "claude-fable-5-2"  # After
```

Most of the Claude Opus 5.5 migration steps also apply to `claude-opus-5-6`. Claude Opus 5.6 has the same prices, rate limits and default effort as Claude Opus 5.5.